**Which Zoom Contact Center endpoints count as "Call Control"?**

There are three, according to the Contact Center API reference in the rest-api skill of the partner-built Zoom plugin (repository anthropics/knowledge-work-plugins). That reference mirrors Zoom's official API Hub OpenAPI document, and its base URL is `https://api.zoom.us/v2`.

```
PUT  /contact_center/engagements/{engagementId}/recording/{command}   engagementRecordingControl
POST /contact_center/users/{userId}/commands                          userControl
GET  /contact_center/users/{userId}/devices                           Listuserdevices
```

The PUT controls an engagement's recording, the POST performs command control of a user, and the GET lists a user's devices. Scope names are defined per operation, so check each operation's API Hub page for its exact scopes before you implement the call.